A developer building a recipe assistant for a meal-kit company wants Claude to use metric units in every reply, starting with the very first one. Her draft code pastes that rule onto the front of the customer's opening question.

The Claude Messages API has a dedicated place for this. A system instruction, meaning a direction from the application about how Claude should respond, goes in the top-level `system` field when it should apply from the first turn. In Python:

```python
message = anthropic.Anthropic().messages.create(
    model="claude-opus-5-6",
    max_tokens=1024,
    system="Give all quantities in metric units.",
    messages=[{"role": "user", "content": "How much flour for two loaves?"}],
)
```

The field sits beside `messages`, outside the list of turns. Its spelling changes in some SDKs: Ruby calls it `system_`, while C# and Go call it `System`.